**Q: My Claude Code hook on `auth_success` should run after every completed sign-in, right? It didn't fire this time, though the claude.ai login went through.**

Not after every one. The `Notification` hook matcher `auth_success` fires when authentication completes, with one exception. If you sign in to claude.ai from a terminal session and the sign-in completes, but Claude Code can't save the new credentials to its credential storage, Claude Code fires `auth_storage_failure` in place of `auth_success`. That may be what happened to you.

To catch the failed save, add a `Notification` hook whose matcher is `auth_storage_failure`. That matcher requires Claude Code v2.1.288 or later. An empty matcher (`""`) fires on all notification types, so it covers both outcomes too.